Something looks contradictory at a newsletter-drafting service: a publisher's account is flagged as limited, yet some of its drafts still generate. The developer is about to disable the account just to make the behavior consistent.

The flag is `enforcement_status` on the publisher's Claude Platform user profile, the record kept for each end customer. The value `restricted` means at least one enforcement action is open and none of them is a ban. A restriction limits how Anthropic serves the end customer until it ends, and some requests might still succeed, which matches what the developer sees.

Before disabling anything, read `expires_at` on the entry in `enforcement_actions`. A restriction with an end date might cover only some models, and the service doesn't need to stop serving the publisher. A `null` there means no end date. On Claude Platform on AWS, these fields don't always report actions.